**Q: I've used pipx for years and thought it was still the default for running Python tools. Should my Agent Skill use it, or has it been replaced?**

For one-off Python commands in an Agent Skill, `uvx` has become the standard recommendation, but `pipx` remains a mature and reliable alternative. Its advantage is broader availability through OS package managers: `apt install pipx` or `brew install pipx`.

The two have a lot in common. Like `uvx`, `pipx` runs Python packages in isolated environments, isn't bundled with Python and needs a separate install. The command form differs:

```bash
pipx run 'black==24.10.0' .
pipx run 'ruff==0.8.0' check .
```

With `uvx`, the second command would be `uvx ruff@0.8.0 check .`. Choose `pipx` when installing from `apt` or `brew` suits your users, and name it as a prerequisite in `SKILL.md`.